Where the Claude API request normally carries an object, the maintainer of a farm-sensor reporting tool wants a bare number to go out. Go's type checker refuses, since the field expects a parameter struct from the Anthropic Go SDK.

The generic function `param.Override[T](any)` solves the mismatch. Its type parameter names the struct being replaced, and its argument is the custom value that gets sent in the struct's place. With `anthropic.FooParams` as a placeholder for the real parameter type:

```go
custom := param.Override[anthropic.FooParams](12) // 12 is sent, not an object
```

The function lives in `github.com/anthropics/anthropic-sdk-go/v2/packages/param`. It swaps out a whole struct. Changing or adding individual keys inside a struct is the job of `.SetExtraFields(map[string]any)`, which is for trusted data only, and restoring stored JSON is better done with `param.SetJSON` (SDK v1.20.0 or later).